**I'm pretty new to this and want to try listing a role's permissions from the terminal. I assume I pass my compliance key as a bearer token. Is that right, and what else does the request need?**

That's right. Anthropic's curl example for the Claude Compliance API's List Compliance Role Permissions endpoint sends the key in an `Authorization: Bearer` header, read from the `ANTHROPIC_COMPLIANCE_API_KEY` environment variable. It also sets an `anthropic-version` header to `2026-10-21`:

```bash
curl https://api.anthropic.com/v1/compliance/organizations/$ORG_UUID/roles/$ROLE_ID/permissions \
    -H 'anthropic-version: 2026-10-21' \
    -H "Authorization: Bearer $ANTHROPIC_COMPLIANCE_API_KEY"
```

The host is `api.anthropic.com`. Before running it, set `ORG_UUID` to the organization's identifier and `ROLE_ID` to the role's identifier, since the shell substitutes both into the URL.